Mei teaches songwriting online and wants paying fans to join live evenings through her iPhone app. She worries about chaos: everyone talking at once, no order for questions, and nobody sure who is speaking.

Her case matches "premium creator rooms", one of five iOS Video SDK scenarios in the partner-built Zoom plugin in Anthropic's knowledge-work-plugins repository. The scenario lists host and moderator controls, audience visibility rules and a hand raise queue. It also specifies an event-driven participant list and speaker highlights, so both update in response to session events.

Mei's developer can turn that into a feature list. Mei and a helper get the host and moderator controls, rules decide how the audience is visible, fans with questions wait in the queue, and the person talking is highlighted.